# Reviewer's Checklist: What Stays and What Shrinks in an S&P Global Corp Dev Tear Sheet

The Corporate Development (Corp Dev) tear sheet from S&P Global's tear-sheet skill profiles an acquisition target for an internal deal team and aims for two pages. A reviewer can test a draft against these rules from the skill's reference.

- **Strategic Fit Analysis is present in full.** The reference names it the signature section. It maps overlaps and complements with S&P Capital IQ Business Relationships data, and skipping or compressing it is not allowed.
- **No Strategic Fit bullet exceeds three sentences.** Each runs 2-3 sentences, opens with the insight and backs it with one specific data point. The reference reports that bullets frequently swell to 5-7 sentences and blames this, above other causes, for a third page. Surplus detail belongs in Integration Considerations.
- **Capital Structure is compact.** Four rows sit under the financial summary: Total Debt, Cash & Equivalents, Net Debt and Net Debt / EBITDA. They come from balance sheet data already pulled. A single sentence below interprets leverage for a buyer, for instance that it is manageable for an investment-grade acquirer yet would compound leverage in a leveraged buyout (LBO) scenario.
- **A public target has Valuation Context.** If the tools returned valuation multiples, it must appear, and Ownership Snapshot (Section 7) is cut for space before it. It should read as market context for a bid, because the team builds its own discounted cash flow models.
- **A private target has no trading multiples.** Their absence is correct. Precedent transactions, meaning recent comparable deals, are still worth showing if data exists.